**Q: Skill creation toggle on Claude.ai. What does a change look like in the activity feed?**

It is recorded as an update with `type` `"claude_ai_skill_creation_enabled"`. Call the Compliance API's `GET /v1/compliance/activities`, find the `ClaudeOrganizationSettingsUpdated` activity, and look through its `updates` array, which lists the changed settings, for that identifier:

```json
{
  "type": "claude_ai_skill_creation_enabled",
  "previous_value": true,
  "current_value": false
}
```

Both `current_value` and `previous_value` are optional booleans that can also be null. Take care not to confuse this entry with `"claude_ai_skill_publish_policy"`, which is a separate setting whose values are strings such as `"review"`. The Claude.ai skill creation setting uses only true, false or null.